**Collapsing thirty turns and keeping the last four**

A long-running assistant on Claude Fable 5.1, a model with preserved thinking, squeezes its first thirty turns into a paragraph and resends the final four exactly as they were. The thinking blocks in those four now sit behind content that changed after Claude wrote them. One way out is stripping the thinking from the four kept turns. The other is leaving the summary for the API to write. These are the two options on Claude Platform for trimming, collapsing, or summarizing history without failing the prefix check.